**Polling List Review Notices**

`GET /v1/compliance/review/notices`, in the Claude API's beta Compliance API, can be polled for new notices from Anthropic. Store the largest `created_at` value you have read, and send it on the next poll as the at-or-after filter `created_at[gte]`. Read every page of the results and match notices by `id`. Store the new largest `created_at` only after you have read the last page.

```bash
curl -G https://api.anthropic.com/v1/compliance/review/notices \
    --data-urlencode "created_at[gte]=$LARGEST_CREATED_AT" \
    -H 'anthropic-version: 2026-10-21' \
    -H "Authorization: Bearer $ANTHROPIC_API_KEY"
```